A bookkeeper named Devon handles the accounts for three local restaurants. Before he suggests connecting an AI assistant to a client's payments account, he wants to know what kind of data and actions such a connection would reach.

The PayPal connector's listing in the Claude marketplace answers this in one sentence. According to that listing, the PayPal MCP server allows AI assistants to programmatically access and manage PayPal account information, transaction details and payment processing. It adds "and potentially other financial services offered by PayPal," so that last category is described as possible and not promised. Devon can note two things for his client. The access described is programmatic, meaning the assistant works through the server's tools, and it covers managing as well as accessing. Account information, transaction details and payment processing are the three areas named outright.